Literature Reality Check, Phase 9 of the Parameter Fixation Strategy reference in Anthropic's bio-research plugin, uses PubMed to see how others decided which project choices to fix and which to let float. Search 1 covers successful projects in the area: what they fixed, what they floated, and whether they pivoted. Search 2 covers failed or stalled projects, often found in discussion sections or preprints, and whether they over-constrained. Search 3 covers method papers and how technology developers chose applications.